# Decision guide: which Claude for Office access statement to write

For a new deployment of the Claude for Office add-in, the claude-for-msft-365-install plugin's access-policies command recommends `access_policies`, a JSON list of allow and deny statements. The older-style flat list, `disabled_features`, is still supported when a simple off switch is enough. The choice of statement depends on what the rule must cover.

**Should a feature be off for all users?** Write a `deny` without a `resource`. It applies everywhere and behaves exactly like an entry in `disabled_features`. This one stops all skill authoring:

```json
{ "effect": "deny", "action": "skills.authoring" }
```

**Should the add-in stay off on documents with a particular Microsoft Purview sensitivity label?** This is the common ask, according to the command. Deny `addin.access` on an `open_file` resource (the open document) whose identifier is `{ "type": "mip_label_guid", "equals": "<guid>" }`, and add a `description` if you want one.

**Are the files unable to carry a label, as on a network share?** Block by location, giving a path prefix to the `startsWith` operator:

```json
{
  "effect": "deny",
  "action": "addin.access",
  "resource": {
    "type": "open_file",
    "identifiers": [{ "type": "file_path", "startsWith": "//fileserver/restricted/" }],
    "description": "Restricted share"
  }
}
```

**Should the add-in run only on approved labels?** Use `"effect": "allow"`, and expect a change of default. As soon as one `allow` exists for a given action and resource type, that scope becomes default-deny. A file passes only if it matches the identifiers of an `allow`, so unlabeled files stop passing as well. Where a file matches both an `allow` and a `deny`, the `deny` wins.